How often a resource changes decides which tool handles it in Claude Managed Agents. Sessions are dynamic, so application code drives them using the SDK; this side is called the data plane. Agents and environments stay relatively static, so they are managed from the command line with `ant`; this side is called the control plane. The recommended arrangement pairs the CLI with control and the SDK with data.